`HardDeleteMediaVersions` and `ProbeUnderVerifyPrefix` are the statements that carry `s3:DeleteObjectVersion` among the ingest, read, maintenance, media-erasure and verify roles in Anthropic's Enterprise Frontier Safeguards (EFS) CloudFormation template for a customer-held Amazon S3 bucket. The first belongs to the media-erasure role and covers `media/` and `safeguards-data/media/`. The second belongs to the verify role and covers `verify/` and `safeguards-data/verify/`. The maintenance role holds `s3:DeleteObject`, which is a soft delete, and never removes a version. The ingest and read roles have no delete action of either kind.